**Do I have to allowlist the strings "back" and "reload" in my URL policy?** *They come through the same `navigate` input as real addresses, and they obviously aren't hosts.*

No special case is required, since your policy never receives them. In the SDK browser toolset (beta, Python and TypeScript), the SDK bypasses the URL policy whenever `navigate` is given `"back"`, `"forward"` or `"reload"`. Your driver's `navigate` method still gets those values in `input.url` and has to handle them.

The policy is also tied to `navigate` alone. Calls to other members, such as `left_click` or `screenshot`, don't trigger it. A click that follows a link therefore goes unchecked by the policy; request interception in the driver and container egress rules are the places to deal with that traffic.